Code written against the Zoom Video SDK for Windows includes four SDK headers, after `<windows.h>` and `<cstdint>`:

```cpp
#include "zoom_video_sdk_api.h"
#include "zoom_video_sdk_interface.h"
#include "zoom_video_sdk_delegate_interface.h"
#include "zoom_sdk_raw_data_def.h"    // For YUVRawDataI420
```

To locate them, look where the Zoom plugin's build errors guide (in the anthropics/knowledge-work-plugins repository) expects headers to be kept. All four files, together with a `helpers/` subfolder of additional `.h` files, belong in the folder `SDK/h/`.